**How does srt judge "this path exists" for a name with wildcards in it when symlinks or unreadable directories are involved?**

Anthropic Sandbox Runtime (srt) reads an entry with `*`, `?`, `[` or `]` as a pattern, and also as a path if that name exists. The existence test differs for denies and allows.

For a deny, a symbolic link of that name counts as existing, and so does a path that cannot be looked at. If `/locked` cannot be searched when the command is wrapped, an ordinary pattern such as `/locked/*.pem` is also taken for the path it spells and is denied like any uninspectable path there.

An allow is stricter: the path has to be there as itself. If any component, from the first one with such a character on, is a symbolic link, the entry is a pattern only.